**Can I use my Admin API key for the MCP tunnels endpoints?**

*Managing tunnels feels like an admin job, so I assumed an Admin API key would be the right credential.*

Admin API keys aren't accepted there. Every MCP tunnels endpoint on Claude Platform (research preview) expects an access token that you obtain through Workload Identity Federation, usually shortened to WIF. That token has to carry the `workspace:manage_tunnels` scope.

After the WIF exchange, send the resulting token as a bearer credential:

```
Authorization: Bearer <token>
```

The requirement covers all operations at `/v1/tunnels`, including listing tunnels. It is specific to Claude Platform, as tunnels in Claude Enterprise have their own tunnel credentials.